A graduate student counting positive results in a table sees each antibody listed twice and is about to tally them as eight separate data points.

That would overcount. In Binder Gauntlet's PD-L1 back-test (`backtests.md`, Anthropic's anthropics/life-sciences repository), the screen takes one chain per binder, so each antibody's variable region (Fv) had to be joined into a single chain. This was done twice for atezolizumab, durvalumab, avelumab and BMS-936559: heavy variable domain, a (Gly₄Ser)₃ linker, then light variable domain, and the reverse order. The constructs are the guide's own, made for that page. None is a marketed format, and no linker is resolved in any of the deposited structures. The page states that the two orientations of one antibody are not independent observations, so each antibody should count once.